Roughly 1 MiB for a tool input, or for a text entry of a tool result, is the most a Claude Enterprise reviewer can get, and it has to be requested; without a request, each is cut at 10,000 bytes. Those limits belong to the Compliance API's session transcripts, local (users' machines) and remote (cloud). Data that shows just a shortened summary of the input and the result's size and success is what OpenTelemetry logging for Cowork and Claude Code emits, though Claude Code can add result content through an optional setting with a size cap.